**Q: A contractor role should read environments but never change them. I've denied `CreateEnvironment`, `UpdateEnvironment` and `aws-external-anthropic:Delete*` on Claude Platform on AWS. Done?**

Not yet, as two gaps remain. The `Delete*` wildcard does not block `ArchiveEnvironment`, so `POST /v1/environments/{id}/archive` stays reachable if the role is granted it. Nothing in your list matches `ProcessEnvironmentWork` either, the action that self-hosted sandbox workers use to poll, acknowledge, heartbeat, stop and post results on work items. Closing every write route under `/v1/environments` requires denying five AWS IAM actions:

```text
aws-external-anthropic:ProcessEnvironmentWork
aws-external-anthropic:DeleteEnvironment
aws-external-anthropic:ArchiveEnvironment
aws-external-anthropic:UpdateEnvironment
aws-external-anthropic:CreateEnvironment
```